After a town-hall session, a community organizer wants the conclusions from every small group collected in one view. Her volunteer backend developer already stores a record per room. The cross-room sync example in the Zoom plugin for Claude shows the aggregation step: a GET endpoint keyed on `parentUUID`, the original meeting's UUID, which links all breakout rooms to the main meeting.

```javascript
app.get('/api/meeting/:parentUUID/state', async (req, res) => {
  const rooms = await db.find({ parentUUID: req.params.parentUUID });
  const aggregated = rooms.reduce((acc, room) => {
    return { ...acc, ...room.state };
  }, {});
  res.json(aggregated);
});
```

The endpoint `/api/meeting/:parentUUID/state` finds all rooms with that `parentUUID`. It then uses `reduce`, starting from an empty object, and object spread to merge each room's `state` into one object, which it returns as JSON.